The Legal Builder Hub plugin in Anthropic's `claude-for-legal` repository treats each install and each update of a community skill as a trust decision. The reason is that installed community skills run with the user's access to client data, matter files and the team's playbook. Its defense has four layers: an admin-controlled allowlist, display of the raw skill text instead of a summary, heuristic scans, and human approval every time. The plugin's README says none of the four is sufficient on its own.